**Q: I thought I had to move a cache marker onto the newest message by hand on every turn. Is there an easier setup for a multi-turn Claude API chat?**

The API can place that marker for you. A multi-turn conversation can use two prompt cache breakpoints, which mark where a cached prefix ends. You set the first one explicitly at the end of the system prompt. The API places the second at the end of the message history when the request includes a top-level `"cache_control": {"type": "ephemeral"}`. In this Python fragment, `cached` is your own helper that marks the system block as a breakpoint:

```python
request = {
    "system": [cached({"type": "text", "text": system})],
    "messages": messages,
    "cache_control": {"type": "ephemeral"},
}
```

Add the model and `max_tokens` as usual.